**Q: I'm wiring a data.cms.gov dataset into the anthropics/healthcare fraud-detection skill. My instinct is to look the link up at fetch time instead of pasting it in. Does that match the convention?**

A: It does. For data sources with the fetch kind `cms-catalog`, the skill's `REFERENCE-DATA.md` says never to hardcode the download URL. Resolve it from the catalog at `https://data.cms.gov/data.json` instead: match the dataset title with a regex, then take the latest CSV `distribution`. The stated reason is that the catalog always carries the current release path, even after CMS rotates the GUID. The `opt_out` table, for example, is found by the title `Opt Out Affidavits`.